**Q: How does the marketing plugin's competitive brief split things between Opportunities and Threats?**

The competitive-brief skill in Anthropic's knowledge-work-plugins repository gives each its own list. Opportunities, the fifth part of the brief, has four items: positioning gaps you can exploit, messaging angles your competitors have not claimed, audience segments they are underserving, and content or channel opportunities. Threats, the sixth part, has three: areas where competitors are strong and you are vulnerable, trends that favor their positioning, and recent moves that could shift the market. An audience that a rival underserves therefore belongs under Opportunities, while a rival's recent move that could shift the market belongs under Threats.